Priya writes a small script for a library's catalogue team. It calls one tool on a Model Context Protocol (MCP) server and exits. She never needs live updates, and she resents carrying code for features that the script will not touch.

Her case is the reasoning behind the separation of concerns in MCP proposal SEP-2575, "Make MCP Stateless" (created 2025-06-18, status Final). The proposal splits the old initialization handshake so that each component has one well-defined responsibility, aiming for a more modular, flexible and understandable protocol. Clients use only the parts they need, which the proposal calls the "pay as you go" principle: simple stateless features by default, with the overhead of stateful, long-lived connections only where required.

Under this design Priya's script sends its self-contained request and leaves `subscriptions/listen`, the notification RPC, unused. The SEP is a historical record, and the current MCP specification is authoritative.